`draining` (**Draining** in the Claude Console) is the status that an External Storage, Anthropic's record of your bucket, takes after the last workspace is detached in Enterprise Frontier Safeguards (EFS, in beta). It can show early and has no end date, so don't rely on it. For a Google Cloud bucket, send test requests with no sensitive data from each workspace and repeat this listing, with your bucket name and organization ID, until no new objects arrive:

```bash
gcloud storage ls --recursive --long gs://acme-claude-retention/8a3f2c1e-5b7d-4e9a-a1c6-2f4e8d0b7c35/safeguards-data/slab/
```